**Q: I assumed Claude Cowork was HubSpot Marketing's first exposure to Claude. Did they have to be talked into trying it?**

No, the team already knew Claude well. Chloe Tambe, Director of AI Transformation at HubSpot, said the Marketing team were extensive Claude users before Cowork arrived, with individual chats, shared projects, artifacts and integrations woven into daily work. Because of that history, she said, the team didn't ask "should we try this?" when Cowork came along. Its question was "how fast can we go further?" Tambe gave this account in a Claude customer Q&A with HubSpot leaders about scaling Cowork.